Fifty dollars per million output tokens and $10 per million input tokens were the two basic rates. Writing a million tokens into the prompt cache added two more: $20 when the cache lasts 1 hour and $12.50 when it lasts 5 minutes. Reading those tokens back from the cache was the lowest rate of the five, at $0.25 per million. All amounts are in USD, and together they were the launch prices of Claude Fable 5.1.